**Replacing raw HTTP with a Claude SDK removes a chore**

An application that calls `/v1/sessions` or `/v1/memory_stores` on the Claude API over raw HTTP has to set the required beta header itself, such as `anthropic-beta: managed-agents-2026-04-01` for sessions or `anthropic-beta: agent-memory-2026-07-22` for memory stores. After a move to a Claude SDK, that header code can go. The right value for agents, sessions, environments, tunnels and memory stores is added by the `client.beta` namespace or its per-language equivalent, for example `client.Beta` in Go.